**Timeline of a multi-segment render in the QuickDesign UGC video pipeline**

The order of work in the QuickDesign skill's UGC video pipeline, which uses Seedance 2.0 reference-to-video (`seedance-2.0-r2v`), is set by one dependency: later segments need the audio of the first.

**First, Segment 1.** It renders by itself, ahead of all the others. On multi-segment plans the pipeline then stops for the user's approval.

**Next, audio extraction.** The approved segment's sound is saved to a file:

```bash
quickdesign video extract-audio <seg1.mp4> -o <seg1-audio.mp3>
```

**Then, Segments 2..N together.** These are independent of one another and run in parallel. Each call passes the extracted file as `--reference-audio`, which supplies the `audio_urls` reference through which Seedance 2.0 natively matches the voice character. The pipeline document reports a validation result for this: ZCR within about 0.001 of the Segment 1 baseline.

**Last, concatenation.** The rendered files are joined:

```bash
quickdesign video concat <seg1.mp4> <seg2.mp4> <segN.mp4> -o <final.mp4>
```

Because the middle stage is parallel, total wall time is approximately the time for Segment 1, plus the longest of the parallel segments, plus the concat. The document puts this at about 6-8 minutes for a 36-second video.

Of the finished result, the document claims visual coherence. Angle and framing differ from segment to segment on purpose, as cinematography, so the cuts come across as a director's choice while a single voice character carries through the whole video.